Custom tool definitions are how a developer describes tools of their own in Claude Managed Agents. They sit beside the built-in toolset, the group of tools that Managed Agents supplies, so an agent's tools come from one of those two origins. A third piece of the tools feature is the tool result wire format, which is the defined shape that tool results take.